**How to move operational work off the founder**

These steps apply the workflow automation ideas in Anthropic's "The founder's playbook: Building an AI-native startup," which likens the capability to an "on-demand, automated ops team."

**Step 1: List the recurring work.** The playbook names scheduling, CRM (customer relationship management) updates, weekly reports, documentation upkeep, content publishing and compliance tracking, along with managing the connections between the company's tools and systems. In a lean startup this load lands mainly on the founder and taxes the time and attention that should go to higher-order decisions.

**Step 2: Configure tasks to happen automatically.** Three examples from the playbook show the goal. A deal moves and the CRM updates. The weekly report compiles itself. A product change is matched by an update to the product documentation.

**Step 3: Connect the systems.** According to the playbook, Claude Cowork integrates with the interconnected systems a startup runs on, including its project management tool, communication stack and data sources, without needing someone to build and maintain those integrations. In what the playbook calls Day Zero startups, the person who would do that work is almost always the founder.

**Step 4: Redirect the freed attention.** The playbook describes the AI-native founder as much more an orchestrator of agents than an individual contributor. Time that once went to execution goes toward generating ideas and directing the AI agents, tools and any small team that carry them out.

**Step 5: Keep directing.** Founders who effectively harness AI's research, automation and agentic coding capabilities can operate with far more leverage than their headcount suggests, the playbook says, and can give most of their time to the work that matters. It also warns that this work doesn't happen on autopilot, since the founder must know how and when to apply the tools.